**Do I have to upload my budget file to compare scenarios in Claude?**

*I assumed I'd need to export our budget spreadsheet and attach it before Claude could chart any scenarios. Our numbers aren't final either. Should I wait?*

There's no need to wait, and no file to attach. For a side-by-side budget scenario comparison in a Claude app chat, the figures you type in your message are all the context Claude works from. Give a total and a percentage split across your main categories, for example "about $2.1M, roughly 60% programs, 25% ops, 15% fundraising." Approximate figures work because the charts compare the shape of each scenario. They aren't meant to be a finished budget.